Nothing warns you when the Anthropic SDK authenticates to the Claude API with an old static key in place of a federated token. To find the winning credential source, run the CLI's `ant auth status` within the workload or read the SDK debug logs. If the key is reported even though Workload Identity Federation is set up, look through shell profiles, CI secrets and the container environment for a leftover `ANTHROPIC_API_KEY`.